**Security review question: does Anthropic own the hardening of the Docker Compose files for a Claude Enterprise MCP tunnel? I assumed that copying them exactly meant our security requirements were covered.**

That assumption is wrong. The files that Anthropic documents for running an MCP tunnel with Docker Compose (the `.env` file, `docker-compose.yaml` and the config files) make up a reference deployment. Adapting that reference to your organization's security requirements is the responsibility of the engineer who deploys the tunnel stack on the Linux host.

The reference does include hardening, such as a non-root `user: "65532:65532"`, `read_only: true` and `cap_drop: ALL` on each service. Treat those settings as a starting point, compare them with what your organization requires, and change the files where your requirements differ.